**Evidence from run artifacts, not assumptions**

Believing that every eval case ran in its own environment is different from confirming it in the artifacts a run leaves behind. The confirmation matters when tuning a Claude-powered app over many rounds, because the harness or serving platform might change how it reuses environments, batches work or sets defaults mid-run, which makes scores from different rounds incomparable. Pinning the runner and its dependencies throughout the loop is the companion safeguard. Neglecting these precautions is called letting the platform shift under the loop.